**Troubleshooting: handling an unexpected refusal on Claude Platform**

*Symptom.* An application receives a refusal, and the developer needs to identify it, decide how to respond, and retry correctly.

*Confirm what arrived.* On Claude Platform, a refusal is a response with documented fields. Compare what the application received against those fields, and read the description of when a refusal arrives. If the work ran in a batch, in a thread, during compaction, or in Managed Agents, read how refusals show in that setting, since all four are covered.

*Read the category.* The refusal category is the next thing to inspect. For each value, the category documentation gives its coverage, the models that return it, and the way to handle it. Match your handling to the specific value.

*Check for a credit token.* Fallback credit is redeemed through a credit token, and a refusal has one under defined conditions. The redemption documentation lists those conditions along with what the retry must match. Treatment is given per mode and per platform, so find the combination that the application runs on.

*Inspect the retry layer.* If the application uses client-side fallback, which is SDK middleware for falling back to another model, that middleware has retry rules of its own. Its names and options are documented per SDK, and it differs across languages. Verify the configuration against the entry for the language in which the service is written.